**`usage.iterations` and the helper's next turn**

`usage.iterations` is where the SDK thread helper looks to learn who answered on a message thread (beta). An entry of `fallback_message` there means that a fallback model wrote the response, through server-side fallback, which works with threads on the Claude API. The helper keeps the response in the conversation. Its next turn goes out as a create request with the full conversation, and it does so without first waiting for a 404 error. The `model` and `fallbacks` values on that request are the ones you set.